**Q: Requests from Claude Code to my HTTP MCP server fail on big exports. The response is compressed and small on the wire, so size can't be it, right?**

It can. Claude Code stops reading a response from an HTTP or SSE MCP server when it passes 16 MiB, and the request fails. That limit is measured after decompression, so a small compressed transfer can still go over it. It applies to one JSON response body, or to one event of an event stream.

Since you maintain the server, the fix is to return less data per response. Paginating results is one way to keep each response under 16 MiB.